**PHP SDK: `extraHeaders` or middleware for `X-Api-Key`?**

*Our proxy needs `X-Api-Key`. Can I just put it in the Anthropic PHP client's `extraHeaders`?*

Avoid that. A request carrying its own `extraHeaders` replaces the client's set, and each endpoint under `$client->beta` that needs a beta header carries them, so your header would vanish on those calls. The PHP SDK for Claude API version `2026-10-21` sends the key as `Authorization: Bearer`, and a middleware is the way to move it back:

```php
use Anthropic\Client;
use Psr\Http\Message\RequestInterface;
use Psr\Http\Message\ResponseInterface;

$sendXApiKey = fn (RequestInterface $request, callable $next): ResponseInterface => $next(
    $request->withoutHeader('Authorization')->withHeader('X-Api-Key', $apiKey)
);

$client = new Client(apiKey: $apiKey, requestOptions: ['middleware' => [$sendXApiKey]]);
```

It removes `Authorization`, adds `X-Api-Key`, and passes the request on.